**`multi_file_format=zip`**

`multi_file_format` is an optional query parameter of the Claude Compliance API's `GET /v1/compliance/apps/code/artifacts/{artifact_id}/versions/{version_id}`, and `zip` is its only value. With it set, an Artifact version that has more than one file comes back as a ZIP archive of its files. The exception is a Claude Doc's or a Claude Sheet's version, meaning an Artifact whose `artifact_type` is `claude_docs` or `claude_sheets`, which never comes back as a ZIP.

```bash
curl "https://api.anthropic.com/v1/compliance/apps/code/artifacts/$ARTIFACT_ID/versions/$VERSION_ID?multi_file_format=zip" \
    -H 'anthropic-version: 2026-10-21' \
    -H "Authorization: Bearer $ANTHROPIC_COMPLIANCE_API_KEY"
```